When no reply has come from Anthropic about a Claude or Console problem, filing the problem again tends to backfire. The new request duplicates the old one and must go through triage a second time, which usually slows things down. The better move is to write a follow-up in the conversation already open, which moves back into the queue with its history intact. Claude support asks users to keep one conversation per issue for this reason.